A logistics team wrote its own HTTP wrapper for a shipment-tracking agent on the Claude API. The wrapper stamps `managed-agents-2026-04-01` on every request. When the team added persistent notes for the agent, a developer appended a second beta value to the calls that manage those notes, and each one now fails with a 400 error.

The notes live in Claude Managed Agents memory stores, a beta feature whose requests use the `agent-memory-2026-07-22` beta header. Sending that value together with `managed-agents-2026-04-01` on a memory store request returns 400. Code that sets beta headers explicitly should swap one for the other: on memory store calls, the wrapper sends `agent-memory-2026-07-22` in place of `managed-agents-2026-04-01`.

Session endpoints keep `managed-agents-2026-04-01`. Amazon Bedrock is the exception for stores, since memory store requests there use `managed-agents-2026-04-01` and should not carry `agent-memory-2026-07-22`.